To allow a forward proxy without cutting the old pods' connections, a running Claude Enterprise MCP tunnel stack that uses the Helm chart's egress policy adds the proxy as an entry under `networkPolicy.egress.mcpServers`:

```yaml
- {cidr: 10.20.0.15/32, port: 3128}
```

List your own MCP servers there too, including those in the release's namespace. The value that can cut those connections, `networkPolicy.egress.anthropic`, stays as it is until a second egress policy change. A new install sets it from the start, as in `anthropic: {port: 3128, cidrs: [10.20.0.15/32]}`.